**Q: I've finished the problem selection workflow from Anthropic's bio-research plugin and now have a fellowship deadline. Which of these documents do I pull from, and for what?**

Skill 9, the meta-framework of the scientific-problem-selection skill, advises building a grant or fellowship application from five outputs. Start with the Integrated Plan from Skill 8, the 4-6 page document that synthesizes the earlier work. Take your specific aims from Ideation (Skill 1). Show risk mitigation using the Risk Assessment (Skill 2), and demonstrate impact using the Impact Assessment (Skill 3). The timeline comes from the Decision Tree (Skill 5), the map of the project's major branch points and decision criteria.